**Before the SDKs and managed options, what did building an agent on the bare Claude API involve, and does that route ever make sense?**

With the Claude API alone, making Claude into an agent meant writing your own loop: ask the model what to do, run the tool, feed the result back, and repeat. You were also responsible for building and deploying the agent scaffolding, which may need tuning as models evolve. Anthropic's Applied AI team says the approach makes sense for agents that require full customization. For agentic workloads that are more predictable and less complex, the team says, optimizing that harness as models and products evolved became tedious.